The `k12-check-for-understanding` skill (anthropics/k12-teacher-skills) gives Claude two rules about figures in math items. First, a figure states in words what it shows: "4 groups of 3 dots each", not "dice". Second, the stem, meaning the question text, says whatever the picture cannot. The skill's example contrasts "Which expression shows the number of groups times the size of each group?", which figure plus stem settles, with "Which expression matches the picture?", which they do not, because factor order is a convention the picture cannot carry.